**Why a first Zoom API call of the day can return 429**

Zoom applies rate limits to the whole account, and every app on it draws from the same quota. An app's opening request of the day can therefore get HTTP 429, the rate-limit status, when a different app has already spent that quota. Limits also depend on whether the account is Free, Pro or Business+, so the account type is the thing to check if they do not match the documentation. Both explanations are from the rate-limiting guide of the partner-built Zoom plugin in anthropics/knowledge-work-plugins.